An insurance quoting tool has run on `claude-sonnet-4-6` for some time. Its developer wants to add a live view of an agent's work, and asks whether that forces a move to a newer model, or whether a Haiku model could handle simpler quotes.

The live view comes from the session event stream in Claude Managed Agents, a beta feature, and `claude-sonnet-4-6` is supported. The full list by family:

- **Sonnet:** `claude-sonnet-5-6`, `claude-sonnet-5-5`, `claude-sonnet-5`, `claude-sonnet-4-6`
- **Haiku:** `claude-haiku-5-5`, `claude-haiku-4-5-20251001`
- **Opus:** `claude-opus-5-6`, `claude-opus-5-5`, `claude-opus-5`, `claude-opus-4-8`, `claude-opus-4-7`, `claude-opus-4-6`, `claude-opus-4-5-20251101`
- **Fable:** `claude-fable-5-2`, `claude-fable-5-1`, `claude-fable-5`
- **Mythos:** `claude-mythos-5-2`, `claude-mythos-5-1`, `claude-mythos-5`, `claude-mythos-preview`

The tool can keep its current model, and either of the two listed Haiku models also works with the stream.